**Notification hooks and pending permission prompts**

Notification hooks in the Claude Agent SDK for TypeScript began firing for pending permission prompts on the SDK path in version 0.3.233. The change matched the behavior of the interactive REPL, where these hooks already fired in that situation. An application built on the SDK that registers a Notification hook can expect it to fire for a pending permission prompt from 0.3.233 onward.